**Finding the highest-return fundraising channels**

A fundraiser who raises money through email, events, direct mail, social media, and other channels may want to know which investments return the most and where resources should go for the greatest impact. Claude can analyze results across all of those channels to answer both questions. Claude Academy gives this example the name "Analyze fundraising performance."